Responsibility for reviewing and verifying every response and piece of information rests solely with the user, and outputs generated by AI may be inaccurate or incomplete. Both points are stated in the listing for the Schwab Advisor Services connector in the Claude marketplace, a professional-use connector that lets advisors who custody with Schwab Advisor Services ask Claude plain-language questions about Schwab Advisor Center® information.